Someone who wants to automate leads, deals and contacts in Zoho CRM from Claude can look to the Claude marketplace for a server that, by its own listing, does this through MCP using actions. That entry can be added to Claude, and its description reads "MCP Server for Zoho CRM Workflows". Its name is simply Zoho CRM, and its address is claude.com/marketplace/plugins/zoho-crm.